An abstract class error at compile time in a Zoom Windows Meeting SDK project can come from a single missing method. The Zoom plugin's "Virtual Method Implementation Guide" (in Anthropic's knowledge-work-plugins repository) explains why: all pure virtual methods of the SDK's C++ interface classes have to be implemented, and that includes the platform-specific ones. A pure virtual method is one whose declaration in the header ends in `= 0`.